# Checklist: updating a Windows workstation to Claude Code 2.1.341

Work through these items when moving a Windows machine to Claude Code 2.1.341, released December 9, 2026. The first two apply only to Windows, and the others were not limited to one platform.

- [ ] **Delete any `PreToolUse` hook that doubles backslashes.** A `PreToolUse` hook runs before a tool call. In 2.1.341, Bash on Windows began refusing most commands whose backslashes such a hook had doubled. The hook hasn't been needed since 2.1.340, and it carries a real risk: it can make `rm` delete the wrong files.

- [ ] **Expect prompts around shortcuts and system files.** Bash commands on Windows started asking before writing, moving or deleting `.lnk` shortcuts and system files.

- [ ] **Trust the folders where VS Code chats begin.** The release restricted chats in VS Code to folders that the user trusts. The home folder gets no exemption.

- [ ] **Check repositories that contain submodules.** Claude began asking before it uses a worktree of another repository, such as a submodule, that hasn't been trusted yet.

- [ ] **Retest MCP sign-in.** Version 2.1.341 changed the way MCP sign-in chooses its local port. Where a provider accepts one port only, name that port with `--callback-port`.

Finish by running `claude --version` to confirm that the update took effect.